A handler that records Claude Code instruction loads usually wants to know which file came in and at what scope. The `InstructionsLoaded` hook event, which fires when a `CLAUDE.md` or `.claude/rules/*.md` file enters context, answers both in its JSON input, alongside the common input fields. The scope is one of `"Managed"`, `"Local"`, `"Project"`, or `"User"` and sits in `memory_type`, while the file's absolute location sits in `file_path`.

```json
"file_path": "/Users/my-project/CLAUDE.md",
"memory_type": "Project"
```